**I have an Admin API key for my organization, so I assumed it would work for adding a service account to a workspace through the Claude API. Is that right?**

No. The Add Workspace To Service Account endpoint, `POST /v1/organizations/service_accounts/{service_account_id}/workspaces`, does not accept Admin API keys. It needs an OAuth access token carrying the `org:admin` scope. There are two ways to get one. You can log in with that scope:

```bash
ant auth login --scope org:admin
```

Alternatively, the token can come from a workload identity federation (WIF) rule. Send the resulting token in the `Authorization: Bearer` header of the request.